Amazon Bedrock identifies Claude Fable 5 with prefixed model IDs, and there are two of them:

| Platform | Model ID |
| :---- | :---- |
| Amazon Bedrock | `anthropic.claude-fable-5` |
| Amazon Bedrock (bedrock-runtime) | `global.anthropic.claude-fable-5` |

Each one ends in `claude-fable-5`, the plain ID that the Claude API uses. The first adds `anthropic.` in front of it, while the bedrock-runtime form adds `global.anthropic.` instead.